The MCP Enterprise Interest Group (Enterprise IG) is an Interest Group in the Model Context Protocol (MCP) community. It identifies and documents the requirements gaps that enterprises encounter when they deploy MCP in production. The gaps it tracks are ones not yet addressed at the protocol level, in areas such as authentication integration, identity propagation, audit and compliance, gateway behavior, scalability and resilience, and configuration management.